If a download from a Claude connector's MCP server fails, one possible cause is that the file's URL answered with a redirect or with a status other than `200` or `206`, since either one ends the download. The storage should also send the file's bytes without compression. When large downloads fail to complete, the storage may be missing a validator that stays identical across responses: a strong `ETag`, which it should send each time if it can. File downloads use `io.modelcontextprotocol/files`, an experimental MCP extension.